**Every memory class in the Python SDK starts with "Beta", so which beta header must I send to use Claude's memory tool?**

None. The memory tool (`memory_20250818`) is a stable Claude API feature and requires no beta header. The prefix reflects where the convenience code lives: memory helpers such as `BetaAbstractMemoryTool` and `BetaLocalFilesystemMemoryTool`, along with the tool runner at `client.beta.messages.tool_runner`, are part of the SDK's beta namespace.

The tool can be added to an ordinary Python call outside that namespace:

```python
message = client.messages.create(
    model="claude-opus-5-6",
    max_tokens=2048,
    messages=[{"role": "user", "content": "Help me answer this ticket."}],
    tools=[{"type": "memory_20250818", "name": "memory"}],
)
```

In that form, your application executes the memory operations and returns the results itself.